A portfolio manager asks why an AI assistant can't simply recall a company's last quarterly numbers from memory, since doing so would seem quicker than looking them up.

The workflow file of the earnings-analysis skill, part of the earnings-reviewer plugin in Anthropic's anthropics/financial-services repository, rules that shortcut out. It calls using outdated earnings data "the #1 mistake in earnings analysis." Its reasoning is that training data, meaning what a model learned before its knowledge cutoff, is outdated.

The workflow therefore tells Claude never to use earnings data from training and not to rely on its knowledge cutoff. Claude is told to search actively for the most recent earnings materials and retrieve them. Before starting, it should check today's date, run a web search for the latest earnings, and confirm that the release is within the last 3 months, searching again if it is older.